If you select **Validate** in the Claude plugin directory's developer portal and see one error with no list of findings, validation halted before it could produce a report. **Couldn't validate that repository** is an example of such an error in the submission form. The cause is a problem with the repository. In the tables of the plugin pre-submission checklist, the checks that behave this way carry the result "Validation stops".